# Briefing: planning an upgrade to Claude Code Action v1.0

**Status of existing workflows.** According to the migration guide for Claude Code Action (`anthropics/claude-code-action`), workflows written for v0.x continue to work, although they produce deprecation warnings. The guide recommends v1.0 for all new workflows and warns that future versions may remove the deprecated inputs entirely.

**Core edits.** The guide's checklist starts with these changes to a workflow file:

1. Point the step at `@v1` instead of `anthropics/claude-code-action@beta`.
2. Delete `mode`, since v1.0 detects the mode itself.
3. Replace `direct_prompt` and `override_prompt` with the single `prompt` input.
4. Rewrite `max_turns`, `model`, `allowed_tools` and `disallowed_tools` as the flags `--max-turns`, `--model`, `--allowedTools` and `--disallowedTools` inside `claude_args`, the input that carries Claude Code CLI arguments.

**An edit outside the step.** The `timeout_minutes` input does not become a flag. It is replaced by the `timeout-minutes` setting of GitHub Actions, which is configured on the job and not among the action's inputs:

```yaml
jobs:
  claude-task:
    runs-on: ubuntu-latest
    timeout-minutes: 30 # Moved to job level
    steps:
      - uses: anthropics/claude-code-action@v1
        with:
          anthropic_api_key: ${{ secrets.ANTHROPIC_API_KEY }}
```

**An optional edit.** Workflows with a `prompt` run in automation mode, which by default creates no tracking comments to show progress. Teams that need those comments can add `track_progress: true`. The checklist marks this step as optional, and using the input with an unsupported GitHub event causes an error.

**Before rollout.** The last item on the checklist is to test the migrated workflow in a non-production environment.